Major containment calls, disclosure, and customer messaging should stay with people, while agents collect evidence, assemble timelines, and draft updates. Containment actions can be sorted in writing into three groups: automatic, allowed for the on-call responder alone, and requiring escalation. Revoking a session or isolating a laptop is simple to undo and suits automation, whereas the business should settle in advance, with recorded thresholds, when to shut down a revenue system. This division of work comes from Anthropic's Michael Moore in "Seven security projects for defenders to start now" (December 18, 2026).